The `tasks` capability is how a Model Context Protocol (MCP) server or client announces support for task-augmented requests under the proposal SEP-1686, created on 2025-10-20. A task-augmented request is one wrapped in a task so that it can be polled and its result fetched later. Any server or client that supports such requests MUST declare `tasks` during initialization. The capability is organized by request category, and boolean properties indicate which specific request types support task augmentation. SEP-1686 is a historical record of the experimental feature in the `2025-11-25` specification and excludes later changes.